Shell scripts run most of the operations work at a newspaper publisher. The site reliability engineer who automates Claude's Slack setup keeps a file of pasted header lines, and teammates regularly forget one when they copy a command.

Anthropic's `ant` command-line tool removes that chore. It exposes the endpoints of the Claude Tag API, the beta API that manages Claude Tag in Slack for Claude Enterprise organizations only, under this prefix:

```
ant beta:organization:claude-tag
```

The `ant` CLI sends the `anthropic-version` and `anthropic-beta` headers automatically, so nobody has to paste them. That matters because a request without the beta header returns `404`. If the scripts later grow into a program, the SDK sends the same two headers on its own, with the endpoints under `client.beta.organization.claude_tag`.